**Comparing `switch`, `close`, `none` and `list` in `/litigation-legal:matter-workspace`**

In the litigation-legal plugin from Anthropic's claude-for-legal repository, the active matter is recorded on one line, `Active matter:`, in the practice-level CLAUDE.md. Four subcommands of the `matter-workspace` skill relate to that line in different ways. A slug is the matter's folder name.

| Subcommand | Check made first | Effect on `Active matter:` | Effect on matter folders |
|---|---|---|---|
| `switch <slug>` | `matters/<slug>/matter.md` exists | Becomes `Active matter: <slug>` | None |
| `close <slug>` | `matters/<slug>/` exists | Reset only if the closed matter was active | History appended, folder archived |
| `none` | None listed | Set to `none — practice-level context only` | None |
| `list` | None listed | Unchanged | Files are read only |

`switch` offers `/litigation-legal:matter-workspace new <slug>` when the matter file is missing. After editing the line, it displays the `matter.md` summary so the user can verify that the matter is the intended one.

`close` does the most. It adds a "Closed" entry with today's date to `history.md`, then moves `matters/<slug>/` to `matters/_archived/<slug>/`. When the matter being closed was the active one, the line takes the value `none — practice-level context only`.

`none` writes that same value without archiving anything, and the skill directs Claude to confirm the change with the user.

`list` reports the result of all three. It goes through `matters/*/matter.md`, takes each status from the front-matter or opening lines, and prints columns for Slug, Client, Matter type, Status, Opened and Active. An `*` identifies the active matter, and anything in `_archived/*` appears beneath its own "Archived" heading.